# From word count to dollars: a 300,000-word manuscript on Claude Sonnet 5.6

An editor wants to load a fantasy trilogy of 300,000 words and ask questions about plot continuity.

**Step 1: convert words to tokens.** The current Claude tokenizer, introduced with Claude Opus 4.7, fits roughly 555k words (or 2.5M Unicode characters) into 1M tokens. Dividing 300k by 555k gives about 540k tokens. The older ratio of about 750k words per 1M tokens applies to models before that tokenizer and would understate the size at 400k.

**Step 2: check the limits.** The trilogy takes a little over half of Claude Sonnet 5.6's 1M-token context window. A reply can reach 128K tokens on the synchronous Messages API. The model accepts images as well as text, so a map from the books can be included, and answers come back as text.

**Step 3: price one pass.** At the base rates of $2 per million input tokens and $10 per million output tokens, 540k tokens in costs $1.08 and a 20k-token report costs $0.20, for $1.28 in total. The Batch API's 50% discount on input and output would bring that to $0.64.

**Step 4: price the same 540k tokens with prompt caching.**

| Operation on Claude Sonnet 5.6 | Rate | Cost |
| :-- | :-- | :-- |
| 5-minute cache write | $2.50 / MTok | $1.35 |
| 1-hour cache write | $4 / MTok | $2.16 |
| Cache read | $0.10 / MTok | $0.054 |

The read rate equals 5% of this model's base input price. Other models can use a different percentage, so the last row must be recalculated after a model change.